`ant beta:sessions create` starts a session in the claude-quickstarts OpenShell demo for Claude Managed Agents, taking `--agent`, `--environment-id`, and `--initial-event`. It can be run from the demo's directory in another terminal, or on any machine with the same `claude-lock.json`. The IDs are pulled from that lockfile with `jq`, keyed by the file that declares each resource:

```sh
agent=$(jq -r '.resources["./agents/openshell-demo.md"].id' claude-lock.json)
environment=$(jq -r '.resources["./environments/self-hosted.yaml"].id' claude-lock.json)
```

The agent's report is read afterward with `ant beta:sessions:events list`, filtered to `--type agent.message`.